Keeping humans in the loop is a condition Anthropic attaches to the AI-assisted work it describes for modernizing legacy code. That work covers mapping the dependencies between parts of a codebase and assisting with strategies for refactoring it incrementally. Anthropic attributes both tasks to Claude Code and groups them on its code modernization page under the label "agentic transformation."